A startup founder compares her timeline of a customer dispute with one that her attorney friend produced using the same tool. The labels at the top of the two documents differ, and she wants to know why.

In the litigation-legal plugin, from the GitHub repository anthropics/claude-for-legal, that label is the work-product header, and it follows from one setup answer. The `cold-start-interview` skill asks who will use the plugin day to day: a lawyer or legal professional, a non-lawyer with attorney access, or a non-lawyer without regular attorney access. The answer feeds the header on every matter briefing, chronology, privilege log and demand draft. Lawyer outputs get the privilege header. Non-lawyer outputs get the "research notes, review with counsel" header. The founder answered as a non-lawyer, so her chronology carries the second one, while her friend's carries the first.